**How does an admin share a brand design system with everyone?**

*We run Claude Desktop on 3P and have three brands. Can I drop all three into one plugin?*

No, each design system gets its own plugin. Put the plugins in a plugin marketplace, such as a Git repository. Inside every plugin, the folder with the brand files must be named exactly `design-system`. A repository with one plugin looks like this:

```text
acme/brands
  .claude-plugin/
    marketplace.json
  acme-design-system/
    .claude-plugin/
      plugin.json
    design-system/
      README.md
      tokens.json
      tokens.css
      fonts/  assets/
```

`marketplace.json` lives in `.claude-plugin/` at the repository root, and each plugin folder has its own `.claude-plugin/plugin.json`. For three brands, make three plugin folders. A plugin must always include `tokens.css`. If a design system appears but Claude can't read it, check the folder name.